`output_format` and "forced `tool_choice`" are two terms in the retry-form rules of fallback credit, the Claude Platform beta in which a retry redeems a refusal's token. Wherever those rules name `output_format`, they include `output_config.format` too. A `tool_choice` is forced when its type is `any` or `tool`.